When a team turns a specialist subagent into a skill and tools in its main agent, a step that Anthropic's single agent loop kit calls folding, the new skill needs a layout. The kit supplies one in five parts: YAML frontmatter with the fields `name` and `description`, a title section, a section headed "How to do it", another headed "Rules and why", and a last one headed "Reference". That layout is kept in the GitHub repository anthropics/single-agent-loop-kit, in the file `skill/templates/skill-template.md`.